**Separating user-created skills from Anthropic-created skills in the Claude API**

Skills listed through the Claude API can be narrowed by who created them. To see only skills made by Anthropic, a request to `GET /v1/skills` (List Skills) passes `"anthropic"`; to see only skills made by users, it passes `"custom"`. Either value goes in the optional string query parameter called `source`.

```
GET /v1/skills?source=anthropic
GET /v1/skills?source=custom
```